Two committee sessions at a professional association's online conference overlap, and Marek, the volunteer who coordinates them, needs to be in both Zoom rooms. He asks which setups tend to work.

The Zoom plugin, a partner-built Claude plugin in the anthropics/knowledge-work-plugins repository, lists three options in its meeting-sdk reference on multiple meetings. The first is two devices, which the reference calls the simplest operationally. The second is two separate processes, which applies to desktop apps. The third is two separate browser profiles or containers, which applies to the web and holds only if the environment supports it.

All three keep the meetings apart, which fits the reference's point that in most SDK/client integrations a single Meeting SDK client instance is designed around one active session at a time. Marek, who owns a laptop and a tablet, can join one session on each.